Half an hour after blocking mobile access for her engineering organization, an Owner noticed that a developer's phone was still showing live updates from Claude Code, and that a colleague was still on a voice call with Claude.

A change to the Mobile app restriction setting (Team and Enterprise plans) takes up to 15 minutes, but things already open can outlast it:

- Voice calls continue until they end, for up to about an hour.
- Claude Code and Cowork screens can keep updating. Most stop within an hour, but on some older app versions an open Claude Code session has no time limit.
- A browser tab may keep showing what it has for a while.
- On older Claude for iOS versions, files and images already on screen may still open.

What she saw fits these known limitations, and waiting may not end the developer's session if his app version is old.